**Raising, warning and check messages in the Anthropic Python SDK**

The CLAUDE.md contributor guide of anthropics/anthropic-sdk-python says that conflicting parameters raise rather than warn, on the grounds that a warning is easy to miss. Code should warn only when it is not also raising. The guide also asks for one message per failed check. Each message includes the actual value or type, so that the reader can tell which check failed.